**Q: Odd one: my Claude tool runner loop ended after two messages, and I never configured any limit. Did I hit some hidden default?**

No hidden cap was involved. The tool runner, a beta feature of the Claude SDKs that runs tools and returns their results for you, finishes by itself once Claude sends a message containing no tool use. Two messages would fit one tool request followed by a plain answer.

An iteration limit exists only when you supply one. The setting is `max_iterations`, and some SDKs spell it differently: C# and PHP use `maxIterations`, Java uses `.maxIterations()`, and Go uses `MaxIterations`. With a limit set, the loop ends at whichever arrives first, a message free of tool use or the cap.